Oluwaseun maintains a shared repository and is writing a Claude Code shortcut that needs to run Git. He would rather name Git specifically than list the shell as a whole.

The example slash commands in the plugin-dev plugin's command-development skill (anthropics/claude-plugins-official) show how. Their `allowed-tools` frontmatter field, in the YAML block at the top of the command file, is a comma-separated list of tools such as `Read` and `Grep`. Bash entries are scoped to one command with a pattern in parentheses. These lines come from four different examples:

```yaml
allowed-tools: Read, Bash(git:*)
allowed-tools: Read, Grep
allowed-tools: Bash(npm:*), Bash(jest:*)
allowed-tools: Bash(kubectl:*), Read
```

They belong to `/review`, `/security-review`, `/test-file` and `/deploy` respectively. For a Git-only command, Oluwaseun can copy the `/git-status` example, which uses `allowed-tools: Bash(git:*)` alone.